**Our servers run on local time. Does that matter when I build the look-back timestamp for a Security posture read, and where in the code should I compute it?**

It matters: `created_at.gte` is computed in UTC and URL-encoded. Compute it once, at the start of the run, before the first request to the Compliance API Activity Feed. For the frequent run, that is the current time minus 4 hours:

```text
query = activity_types[]=org_security_control_attestation_updated
      & created_at.gte={now - 4 hours}
      & order=asc
      & limit=5000
```

The query then stays unchanged until the run ends. Each page request to `GET /v1/compliance/activities` repeats the same filters and the same `order`. What changes between pages is `after_id`, which takes the previous page's `last_id`. The next run works out a fresh timestamp.